**Q: I've just finished writing my first skill for Claude. What are my options for testing it, from quick and casual up to something serious?**

Anthropic's Complete Guide to Building Skills for Claude lays out three levels of rigor. The lightest is manual testing in Claude.ai: you run queries directly and watch what happens, which needs no setup and lets you iterate fast. The middle level is scripted testing in Claude Code, where you automate your test cases so the same validation can be repeated each time you change the skill. The most rigorous is programmatic testing via the skills API, where you build evaluation suites that run systematically against defined test sets.